**Wrong section returned for an exact ID**

A search for the incident ID "INC-2023-Q4-011" should have found a document's Cybersecurity and Software Engineering sections. It came back with Cybersecurity and Financial Analysis instead. This example from Anthropic's Claude with Google Cloud's Vertex AI course illustrates a risk in retrieval-augmented generation (RAG): results can be close in meaning while lacking the identifier that was asked for. The retrieval method behind the miss was semantic search used alone.